Asking Claude to "Add context about [domain]", saying "The skill needs more info about [topic]" or requesting "Improve the [domain] reference" points toward extending a skill that exists, which is Iteration Mode. Requests such as "Set up data analysis for our warehouse", "Generate a data skill for [company]" or "Create a data context skill" call for a new one, which is Bootstrap Mode. Both sets are listed triggers for the data-context-extractor skill in the Data Analyst plugin of Anthropic's anthropics/knowledge-work-plugins repository.